Sealed Safety Data is what a workspace keeps in a customer-owned bucket under Enterprise Frontier Safeguards (EFS), which is in beta. On Google Cloud Storage, that bucket sits in your own cloud account. Holding the bucket doesn't give your team access to the contents, though: your team can't read Sealed Safety Data. You create the bucket with a Terraform file and connect it through the Claude Console or with the Admin API.